**Q: I'm building a small admin table of our Claude agents on Bedrock. What fields will I get for each one when I list them?**

The List Agents endpoint for Claude Managed Agents on Amazon Bedrock (`GET /anthropic/v1/agents`, beta) returns a `data` array of `BetaManagedAgentsBedrockAgentListItem` objects. Every item carries nine fields: `type` (always `"agent"`), `id`, `name` (the human-readable name), `model`, `version`, `resource_arn`, `created_at`, `updated_at` and `archived_at`. One item looks like this:

```json
{
  "id": "agent_011CZkYpogX7uDKUyvBTophP",
  "archived_at": null,
  "created_at": "2026-03-15T10:00:00Z",
  "model": {
    "id": "us.anthropic.claude-sonnet-5-5"
  },
  "name": "My First Agent",
  "resource_arn": null,
  "type": "agent",
  "updated_at": "2026-03-15T10:00:00Z",
  "version": 1
}
```

Plan your table for empty cells, since `resource_arn` and `archived_at` can both be null.